`memory_store.updated` is an event type that Managed Agents webhooks deliberately do not have. These webhooks are the HTTPS notifications Anthropic sends when a Managed Agents resource changes state, and for memory stores they cover `memory_store.created`, `memory_store.archived` and `memory_store.deleted`. Individual memories and memory versions emit no webhook events of any kind. An application that needs per-memory change tracking polls the memory-versions endpoints instead of waiting for a notification.